**Q: A teammate says that after refreshing a Zoom token I have to store the refresh token from the response too, not only the access token. Is she correct?**

She is. The OAuth token lifecycle guide in the partner-built Zoom plugin (in Anthropic's knowledge-work-plugins repository) says an app must save both the new `access_token` and the new `refresh_token` after a refresh. Zoom rotates refresh tokens, which means each refresh returns a new one and invalidates the previous one. The recommended code is:

```javascript
const { access_token, refresh_token } = await refresh();
await saveTokens({ access_token, refresh_token });
```

The guide marks this version as wrong, because the refresh token is never saved:

```javascript
const { access_token } = await refresh();
await saveTokens({ access_token });
```